**How to restrict local sessions, SSH hosts and saved passwords in Claude Desktop**

Three managed settings keys limit where and how Claude Code sessions in Claude Desktop connect: `sshHostAllowlist` restricts SSH sessions to matching hosts, `disableDesktopLocalSessions` turns off sessions that run on the device, and `disableSshSavedPasswords` turns off saved SSH passwords.

```json
{
  "sshHostAllowlist": ["build-01.example.com"],
  "disableDesktopLocalSessions": true,
  "disableSshSavedPasswords": true
}
```

1. **Add the keys to server-managed settings**, the settings pushed through the admin console. Claude Desktop v3.1623.0 or later reads them from there and from the computer. Versions before v3.1623.0 by default apply them from server-managed settings alone once Desktop has fetched those, so this step can't be skipped for older installs.
2. **Add the same values on each computer.** With MDM, use Claude Code's policy: the `com.anthropic.claudecode` domain on macOS or `HKLM\SOFTWARE\Policies\ClaudeCode` on Windows. Desktop's own device management policy is the wrong place.
3. **Prefer the policy when a computer has both** a Claude Code MDM policy and a managed settings file. Where the policy sets any policy key, Desktop by default ignores these three keys in the file.
4. **Keep the host lists identical.** On v3.1623.0 or later a host must match each list that you set, but there are gaps: before Desktop fetches server-managed settings after a launch, when a user signs in to another organization or a personal account, and when `managedSourcesBehavior` is `"merge"`.

For the two `disable` keys on v3.1623.0 or later, `true` on the computer wins over `false` on the server, and `true` on the server wins once Desktop has fetched it. Setting `true` in both keeps the key in force while Desktop has only one source.

To loosen later, add a host to every list, or remove `true` wherever you set it.